**Q: I figured Claude Mythos 5.2 would be the natural successor for a chat that began on Claude Mythos Preview. Will it use the earlier thinking?**

It won't. A switch from Claude Mythos Preview keeps the reasoning in its thinking blocks only when the conversation moves to Claude Fable 5 or Claude Mythos 5. Thinking blocks are the reasoning Claude returns on a turn and that your code sends back later. On Claude Mythos 5.2, or any other destination, the API drops the Mythos Preview blocks for that request, doesn't bill them, and raises no error over them, and the model answers without that reasoning. You don't need to remove them yourself: change the model ID and keep sending the whole conversation.